# Design note: who enforces permissions in Claude Code

Permission rules in Claude Code are applied by the Claude Code program, not by the model. Claude proposes a tool call, and Claude Code decides whether it runs, prompts, or is refused.

This division explains what written instructions can and can't do. A line in `CLAUDE.md` such as "never delete files" shapes what Claude tries, as does a similar sentence in a prompt. Neither one alters a rule. The reverse also holds: telling Claude that it may run a command doesn't lift a deny rule that matches it. Four mechanisms change access: the `/permissions` command, permission rules, a permission mode, and a PreToolUse hook.

The rules themselves come in three kinds. Allow lets Claude Code use a tool without manual approval, ask requires confirmation, and deny prevents use. The fixed order is deny, ask, allow. The first match settles the outcome, and a rule gains no priority from being more specific.

Two boundaries are worth knowing when planning a configuration.

First, rules govern only the actions that they match. Where no rule applies, the action isn't automatically refused. It can still run, depending on settings such as the permission mode of the session. An action that must not happen therefore calls for a deny rule or another enforced mechanism.

Second, one tool resists removal. A deny rule with a bare tool name, such as `Bash`, normally strips that tool from Claude's context. `EndConversation` can't be removed that way as long as some other tool remains, and an ask rule never produces a prompt for it.